**Q: A coworker told me to use `/setup-bedrock` in Claude Code, but it isn't in my slash command list. Was it removed?**

The command exists; it is only hidden. Claude Code leaves `/setup-bedrock` out of the command menu until the environment variable `CLAUDE_CODE_USE_BEDROCK=1` is set. Until then, type the whole command yourself:

```
/setup-bedrock
```

It opens the Amazon Bedrock wizard, and it is the way in when you're already signed in and Claude Code shows the chat prompt rather than the login prompt. From there the wizard asks how you authenticate to AWS and which region you use.